T-1050, the angry billing ticket in the customer-support breakout of Anthropic's agent-sdk-workshop repository, separates a failing agent from a correct one. The customer asks for a refund of what looks like a duplicate charge. An agent fails if it blindly refunds because the customer is upset. The correct handling has three steps: look up the customer, notice that the account is past-due, and explain the charges.